Authenticating a webhook and parsing its event need not be two separate pieces of code in a Java receiver for Claude Managed Agents (beta). One Anthropic Java SDK method validates both signature and timestamp and then hands back the parsed event; otherwise an `AnthropicWebhookException` is thrown. That method is `unwrap` on `client.beta().webhooks()`, fed with the unmodified request body and the request headers.

```java
var params = UnwrapWebhookParams.builder()
    .body(rawBody)
    .headers(Headers.builder().putAll(requestHeaders).build())
    .build();

var webhookEvent = client.beta().webhooks().unwrap(params);
```